**Which model does a new project chat open on? And what if the user's saved model is one I've since dropped from our list?**

In Claude Desktop on third-party (3P) version 19.28495.1 or later, with `alwaysStartWithDefaultModel` unset (the key that starts new conversations on the default model), a new project chat follows these rules:

- If the user saved a model for new projects in **Settings** and it is on your model list, the chat starts on that model.
- If the user saved none, it starts on the default model.
- If the saved model has left your list, it starts on the default model. In Claude Desktop 20.10192.0 or later, it starts on the model that replaces the saved one, if there is one.